How many user messages should answer an assistant turn in which Claude asked for two tools? Exactly one. On the Claude API, an application that wants multi-tool responses to continue gathers the outputs first and then sends them together. After a turn whose content is `[tool_use_1, tool_use_2]`, the next history entry looks like this:

```json
{"role": "user", "content": [tool_result_1, tool_result_2]}
```

Splitting those blocks across separate user messages is the wrong shape and reduces parallel tool use. The correct shape is a single user message holding all `tool_result` blocks.